Workspace scope is the normal setting for a personal or service account key that succeeds a legacy workspace key on Claude Platform: scope it to the old key's workspace. Choose organization scope only if the integration needs more than one workspace, and then send the `anthropic-workspace-id` header on every Claude API request. With the Python SDK, the header can be set once per client:

```python
workspace_client = Anthropic(
    default_headers={"anthropic-workspace-id": "wrkspc_01AbCdEfGhJkLmNpQrStUvWx"},
)
```

Admin API requests refuse this header, so leave it out of them.